**Q: Halfway through a tutoring session, the student switches subjects and Claude needs fresh instructions. Sometimes they should apply to one turn only. What does the Claude API offer?**

Look at mid-conversation system messages. You can append a system message in the middle of a Claude API conversation, provided that the model you call accepts it, so confirm model support first. For the single-turn case there is a turn-scoped variant, and it comes with a beta header of its own.

Both forms are explained at `https://platform.claude.com/docs/en/build-with-claude/mid-conversation-system-messages.md`: how to append the message, which models accept it and which header the turn-scoped messages need. If your tutoring app uses prompt caching, read the part of that page about the effect on the prompt cache as well.